Slides with fonts and colors that don't match your brand call for one check first: which design system was selected for the request. In Claude Slides, the design system is what supplies a brand's fonts and colors to the deck. To see the current selection, go to the message box and open + > Design system.